Claude Code v2.1.345 is the version to reach before February 16, 2027, to keep auto mode's checks on actions. Preparation has three parts:

1. Update every Claude Code install you run to v2.1.345 or later.
2. Stop gateway approval prompts or denials: have the gateway pass the server's checks through, remove `CLAUDE_CODE_AUTO_MODE_SERVER=0` if set, remove `CLAUDE_CODE_DISABLE_EXPERIMENTAL_BETAS=1` if the gateway doesn't need it, and restart Claude Code (`/clear` isn't enough).
3. Test on v2.1.345 or later whether the server checks your setup.

From that date, earlier versions can show a permission prompt, a denial, or a request error.